Claude Platform on AWS serves Create Deployment (Managed Agents beta) at `https://aws-external-anthropic.$AWS_REGION.api.aws/v1/deployments`. The request is signed with AWS SigV4 instead of carrying an Anthropic API key, and it adds a session token header and a workspace header. Here `deployment.json` stands for a file with the JSON body.

```bash
curl https://aws-external-anthropic.$AWS_REGION.api.aws/v1/deployments \
    -H 'Content-Type: application/json' \
    -H 'anthropic-version: 2026-10-21' \
    -H 'anthropic-beta: managed-agents-2026-04-01' \
    --aws-sigv4 "aws:amz:$AWS_REGION:aws-external-anthropic" \
    --user "$AWS_ACCESS_KEY_ID:$AWS_SECRET_ACCESS_KEY" \
    -H "x-amz-security-token: $AWS_SESSION_TOKEN" \
    -H "anthropic-workspace-id: $ANTHROPIC_AWS_WORKSPACE_ID" \
    -d @deployment.json
```